Confirming the signatures and provenance of an MCP tunnel release for Claude Enterprise takes two checks on each of three artifacts: the Helm chart, `tunnel-gateway`, and `tunnel-client`. Both checks need the signing identity and the OIDC issuer. With `REF` set to one artifact's digest reference, the cosign 3 or later commands are `cosign verify` and `cosign verify-attestation`:

```bash
set -- \
  --certificate-identity-regexp '^https://github\.com/anthropics/(mcp-gateway|tunnel)/\.github/workflows/publish\.yml@refs/heads/main$' \
  --certificate-oidc-issuer https://token.actions.githubusercontent.com
cosign verify "$@" "$REF"
cosign verify-attestation --type slsaprovenance1 "$@" "$REF"
```

Repeat the pair for the other two references.